**Q: Which Claude Code settings in VS Code affect how the extension launches Claude?**

Four startup settings control how the Claude Code VS Code extension starts Claude Code:

- `claudeCode.environmentVariables` sets environment variables for chat panel sessions.
- `claudeCode.usePythonEnvironment` activates the workspace's Python environment when running Claude. It requires the Python extension.
- `claudeCode.disableLoginPrompt` skips authentication prompts, for third-party provider setups.
- `claudeCode.claudeProcessWrapper` names the executable that launches the Claude process.

To find them, open VS Code's settings with `Cmd+,` on Mac or `Ctrl+,` on Windows and Linux, then search for a setting's full name, including the `claudeCode.` prefix.